**I assumed sending chat in Zoom's Windows Meeting SDK meant passing a string to a send function. Is that how it works?**

No. `SendChatMsgTo` takes an `IChatMsgInfo*`, not a string. The Windows chat example in the partner-built Zoom plugin, part of Anthropic's knowledge-work-plugins repository, produces that object with a builder every time. It gets an `IChatMsgInfoBuilder` from the `IMeetingChatController`, sets the content, receiver and message type, and calls `Build()`. The controller, the builder and the built message each get a null check before use.

```cpp
if (!g_chatController) return;
IChatMsgInfoBuilder* builder = g_chatController->GetChatMessageBuilder();
if (!builder) return;

builder->SetContent(message);
builder->SetReceiver(0);
builder->SetMessageType(SDKChatMessageType_To_All);

IChatMsgInfo* msgInfo = builder->Build();
if (msgInfo) {
    g_chatController->SendChatMsgTo(msgInfo);
}
```